**Q: I'm doing the Deal Desk workshop and there are two app folders. What's `solution/` for?**

In the Deal Desk workshop for Claude Managed Agents (anthropics/cwc-workshops, under `production-ready-agent`), `solution/` is the finished reference. It is the same Next.js app as `starter/`, except that all the route handlers in `app/api/` are fully implemented. The `starter/` app is the one you build during the workshop: its UI, event reducer and provisioning are done, but its API route handlers are stubbed with TODOs. Begin in `starter/`, and look at `solution/` when you get stuck and need to see a completed handler.